**Link to the EFS setup steps for Bedrock?**

*URL, please. And is storage covered there or somewhere else?*

AWS publishes the steps for Enterprise Frontier Safeguards (EFS) on Amazon Bedrock here:

https://docs.aws.amazon.com/bedrock/latest/userguide/anthropic-efs-enterprise-data-controls.html

Storage is covered in the same place. Use that AWS guide for keys and Safety Cases on Bedrock as well, since Anthropic's other EFS pages describe the Claude Console. As you work through it, remember that EFS on Bedrock is in beta and that it goes live only when your own Amazon S3 bucket is connected, whatever status Bedrock shows beforehand. If you intend to offer EFS to your own customers, follow "Offer Enterprise Frontier Safeguards on Amazon Bedrock" instead.